A down machine must not look healthy just because the day's average was fine, so a machine that is currently down always counts as poor regardless of its OEE (overall equipment effectiveness). Since an outage still in progress has a null duration, the label gives the start, for example "down since 02:20"; "down 0 min" is never drawn. OEE thresholds leave down machines, no-data machines and unconfirmed mappings untouched. Claude for Manufacturing's `daily-production-report` skill applies these rules to its floor schematic.